**I assume every block under `sources.reply_mode` on the Claude Tag Slack channel resource carries some kind of ID. Is that right?**

No, two of them list no fields at all. On the `anthropic_beta_claude_tag_slack_channel` resource in the Anthropic Terraform provider (public beta), which represents a Slack channel set up for Claude Tag, `sources.reply_mode` has six nested attributes, all read-only: `default`, `slack_channel`, `slack_default`, `slack_grid_channel`, `slack_parent_channel` and `slack_workspace`.

The nested schemas for `default` and `slack_default` have no fields listed. The other four do expose identifiers: `slack_channel_id` on `slack_channel` and on `slack_parent_channel`, `slack_workspace_id` on `slack_workspace`, and a nested `slack` attribute on `slack_grid_channel`.